Per-thread `usage.list_cost` in Claude Managed Agents (beta) is a cost figure for one thread of a multiagent session, and it may be missing, since `stats` and `usage` are optional on a `SessionThread`. These figures do not sum to the session total. The session's figure additionally includes session running time, and each figure is rounded independently. When you need the cost of the whole session, read the session-level `usage.list_cost`, which is the authoritative one.